A comment deadline that slips by with nothing filed needs a recorded outcome in Anthropic's Regulatory Counsel plugin. The owner of the `comment-decision` item is asked to add a note and choose `risk-accepted`, meaning a deliberate decision not to comment, or `closed`, meaning a comment was filed. The item is also marked overdue, just as a compliance gap past its due date is, and in both situations a Slack DM is previewed and held until the user confirms. Claude takes these steps from the regulatory-legal gap-surfacer skill.